URL mode elicitation is the Model Context Protocol (MCP) feature in which a server directs a user to an external URL by sending that URL to the client. The 2026-07-28 specification restricts what the URL may contain. An MCP server MUST NOT include sensitive information about the end user in it. Credentials and personally identifiable information are named as examples of what is prohibited, and the list is open-ended, so other sensitive details about the user are covered as well.